# Code Review: A Queue Monitor on Claude Platform on AWS

A teammate submitted a shell script that reads an environment's work queue through Get Queue Statistics, a beta endpoint at `GET /v1/environments/{environment_id}/work/stats`.

```bash
stats=$(curl -s https://aws-external-anthropic.$AWS_REGION.api.aws/v1/environments/$ENVIRONMENT_ID/work/stats \
    -H 'anthropic-version: 2026-10-21' \
    -H 'anthropic-beta: managed-agents-2026-04-01' \
    --aws-sigv4 "aws:amz:$AWS_REGION:aws-external-anthropic" \
    --user "$AWS_ACCESS_KEY_ID:$AWS_SECRET_ACCESS_KEY" \
    -H "x-amz-security-token: $AWS_SESSION_TOKEN" \
    -H "anthropic-workspace-id: $ANTHROPIC_AWS_WORKSPACE_ID")
echo "waiting: $(echo "$stats" | jq '.pending')"
```

**The request is correct.** It targets the regional `aws-external-anthropic` host, signs with SigV4 through `--aws-sigv4`, supplies the access key pair through `--user`, and adds the session token and workspace ID as headers. That matches Anthropic's example for Claude Platform on AWS.

**The label is wrong.** The script prints `pending` under the name "waiting". In the returned `BetaSelfHostedWorkQueueStats` object, `pending` refers to items in processing, those that were polled and have not been acknowledged, and its default is 0. The number of items waiting to be picked up is `depth`. Printing both avoids the confusion:

```bash
echo "waiting: $(echo "$stats" | jq '.depth')"
echo "in process: $(echo "$stats" | jq '.pending')"
```

**Errors are ignored.** The endpoint can answer with HTTP 400 and the code `organization_on_hold` or `claude_code_key_creator_not_member`, in addition to the general HTTP errors that any method can return. The code sits at `error.details.error_code` in the body, so the script should look there before reporting counts:

```bash
code=$(echo "$stats" | jq -r '.error.details.error_code // empty')
[ -n "$code" ] && echo "request failed: $code"
```

The script should also check the HTTP status, which covers general errors as well.